A publishing company has a few hundred staff on Claude Enterprise, and Mei administers the account. Several developers there also have personal Max subscriptions, and they asked her whether work sessions in Claude Code could begin the same way that their personal ones will after mid-August, without each person switching it on.

What they want is auto mode as the default. Anthropic's Claude changelog says that new Claude Code sessions on Pro, Max, and Team plans run in auto mode starting August 14, while on Claude Enterprise auto mode stays opt-in. The company's sessions therefore do not pick up the new default on that date. The changelog gives Enterprise admins a way to change this: they can make auto mode the default through managed settings. As the admin, Mei is the one who can make that change; until an admin does, auto mode remains opt-in on the company's Claude Enterprise account.